The Playground plugin's data-explorer template, used in Claude Code for interactive HTML playgrounds about data queries, APIs, pipelines and structured configuration, organizes its controls panel into six groups. In the order listed, they are source/tables, columns/fields, filters, grouping, ordering and limits. These groups appear on the left side of the page, next to the formatted output and the prompt output on the right.